**Memo to a new teammate: naming github.com repositories in a Claude Tag Bundle**

You'll be editing the repository access of our Bundles through the Claude Tag API. It's a beta (header `experimental-claude-tag-2026-10-21`) that only Claude Enterprise organizations can use. Here is what to know for repositories on github.com.

Every Bundle keeps two lists, and the field name depends on the language:

| List | Default name | Java, PHP | C#, Go |
| --- | --- | --- | --- |
| Write access | `repositories` | `repositories` | `Repositories` |
| Read-only | `read_only_repositories` | `readOnlyRepositories` | `ReadOnlyRepositories` |

An entry such as `acme/billing` has the form `owner/repo`. It points to a single repository, and `owner` is a GitHub organization. This is the one form that works in both lists, which means read-only access is always granted one repository at a time.

An entry such as `acme/*` has the form `owner/*`. It stands for every repository that the GitHub App reaches in `acme`, and it belongs in the write access list only. It isn't a snapshot of today's repositories: if the App comes to reach another repository in `acme` next month, the entry covers that one as well.

Two requests that you'll get often:

- *"Let the Bundle read everything in our organization."* No wildcard does this. List each repository as `owner/repo` in the read-only list. Don't substitute `owner/*`, because that grants write access.
- *"Let the Bundle write to three services."* Name the three repositories. Choose `owner/*` only when the requester wants future repositories included too.